**A teammate upgraded a classic project to the new projects experience, and now it seems to be in our analytics twice. Which field do I join on?**

No field links the two records. An upgrade archives the classic project and creates a separate project in the new projects experience, with its own ID starting with `chan_`. The chats aren't moved; they remain in the classic project. As a result, the Claude Enterprise Analytics API can show the upgraded project under two IDs: the original on `/v1/organizations/analytics/apps/chat/projects`, which reports classic projects, and the `chan_` one on `/v1/organizations/analytics/projects`, which reports the new experience. If you want them presented as one project, you need a mapping between the IDs from outside these responses.